# Worked example: checking a stop reason under Sorbet with the `anthropic` gem

Suppose a typed example script in the anthropic-sdk-ruby repository needs to detect that a response stopped for tool use and pick out the tool-use blocks. Such scripts are checked by Sorbet, which reads the signatures in `rbi/` together with the files in `examples/`. The `rbi/` directory is one of three forms the generated code takes, alongside YARD-documented Ruby in `lib/` (read by Solargraph) and RBS in `sig/` (read by Steep and ruby-lsp).

A first attempt might compare against a bare symbol:

```ruby
message.stop_reason == :tool_use
```

Sorbet reports this as an error, an always-false comparison. The cause is that Sorbet has no literal types, so the SDK declares its API enums as branded `Symbol` aliases and supplies constants for their values, for instance `Anthropic::StopReason::TOOL_USE` and the family `Anthropic::Models::AnthropicBeta::*`. Comparing with the constant resolves the error.

Selecting blocks raises a second issue, narrowing, which means letting the checker know that a value has a more specific type. Ruby's pattern matching with `case … in` does not help: Sorbet never narrows through it, and under the `typed: strong` sigil it rejects it outright as an untyped branch. Three forms do narrow: `case … when Klass`, `is_a?`, and `grep` with a class.

```ruby
if message.stop_reason == Anthropic::StopReason::TOOL_USE
  tool_uses = message.content.grep(Anthropic::Models::ToolUseBlock)
  puts(tool_uses)
end
```

A passing Sorbet run says nothing about whether `rbi/` matches `lib/`. No tool makes that comparison for either signature set, and `steep check` validates `sig/` by itself, so reviewers keep the three in agreement.